# Getting and assigning a Zoom SIP trunk configuration

Reading or assigning a SIP trunk configuration in Zoom falls under the `settings` resource, not `trunks`, in the granular OAuth scope reference that the partner-built Zoom plugin for Claude keeps as `granular-scopes.md` in anthropics/knowledge-work-plugins. Assigning the configuration uses the action word `update`, even though "Assign SIP trunks" uses `write`. The two strings below are each completed with `:admin` or `:master`.

```
Assign SIP trunk configuration  sip_connected_audio:update:settings
Get SIP trunk configuration     sip_connected_audio:read:settings
```